# Token usage on spans: a double-counting warning

Token usage, the token counts in Claude API OpenTelemetry traces, lets you track token spend in your observability platform. It comes with a trap. Each request reports its usage on several of its spans, where a span is one step in a trace. A total taken across every span in the trace therefore includes the same tokens more than once. Any spend metric has to count each token a single time.